**Is programmatic tool calling something only Anthropic can host, or could we build it ourselves?**

You can build it yourself. Programmatic tool calling, in which Claude writes code that invokes your tools without a model round trip per call, is a generalizable pattern with three implementation approaches.

Two run on your own infrastructure. In client-side direct execution, your application runs Claude's code locally, where your functions are defined. In self-managed sandboxed execution, the code runs in a sandboxed container that you build and maintain, with security restrictions.

The third, Anthropic-managed execution, is the feature offered on the Claude API. Anthropic handles container management, code execution and secure tool call communication, and you enable it with a tool definition.